**Am I right that Agent SDK Dev can review an existing app too, including for security, and isn't only a project generator?**

Yes, that's right. Besides its project creation command, the Agent SDK Dev plugin includes verification agents, which are agents that check an application built on the Claude Agent SDK. They look at four broad areas: whether the SDK is used in the correct patterns, whether the code is type safe, whether it follows security practices, and whether its documentation is complete. Security practices are therefore an explicit part of the review. To have the agents run once development is done, ask Claude to "Verify my Agent SDK application".